**The top of a Ruby file that traces its Claude API calls**

Opening a new Ruby file for traced Claude API calls, you need one library to talk to the API and another to register the tracer provider. Once the provider is registered, an argument-free `Anthropic::Client.new` is enough to create the client. The lines that load the two libraries are `require "anthropic"` (Anthropic SDK) and `require "opentelemetry/sdk"` (OpenTelemetry SDK).

```ruby
require "anthropic"
require "opentelemetry/sdk"

OpenTelemetry::SDK.configure do |config|
  config.add_span_processor(
    OpenTelemetry::SDK::Trace::Export::SimpleSpanProcessor.new(
      OpenTelemetry::SDK::Trace::Export::ConsoleSpanExporter.new
    )
  )
end

client = Anthropic::Client.new
```